**Everything under `/v1/compliance/groups` uses one scope, doesn't it? I assumed `read:compliance_org_data` was enough for members too.**

No, the Compliance API splits them. Listing groups (`GET /v1/compliance/groups`) and retrieving one group with Get Compliance Group need `read:compliance_org_data`. Listing a group's members (`GET /v1/compliance/groups/{group_id}/members`) needs `read:compliance_user_data` instead.

A key holding only the organization-data scope can therefore enumerate groups but cannot read who belongs to them, and a key holding only the user-data scope has the reverse gap. To go from the group list all the way through each group's membership, create the Compliance Access Key with both `read:compliance_org_data` and `read:compliance_user_data`.